Create a plugin and Create a version, the two upload requests of the Plugins API on Claude Platform, can fail in ways that leave the outcome unknown. In three cases you need to check what the first attempt stored before doing anything else. The first is a `5xx` response. The second is a response that was lost. The third is an error that might follow your own retry, where an earlier attempt could already have been saved. A `503` with `error_code: "registration_pending"` differs, because that code already tells you the files were stored.